**Self-test: scopes and credentials in the Claude Tag API**

Each question concerns the Claude Tag API, which is in beta and open only to Claude Enterprise organizations. Work out an answer before reading the one given.

**1. A key has only `write:claude_tag`. Can it call a `GET` endpoint?**

It can't. `GET` endpoints require `read:claude_tag`, and write access doesn't include reads.

**2. The same key sends a `POST` that changes a resource. Is the response stripped of that resource?**

No. A change returns the changed resource, even to a key that lacks the read scope.

**3. Which scope does a `DELETE` need?**

It needs `write:claude_tag`, which covers all `POST` and `DELETE` endpoints.

**4. An Enterprise Admin API key has several scopes, but neither of these two. What can it reach?**

Nothing in this API. Access comes from `read:claude_tag`, `write:claude_tag`, or both together.

**5. How does a request say which organization it targets?**

It doesn't. The key belongs to the Claude Enterprise organization as a whole, and the request acts on that organization.

**6. A correctly scoped key is sent with cURL in `x-api-key` alongside `anthropic-version: 2026-10-21`, and every call returns `404`. What is the likely omission?**

The request lacks `anthropic-beta: experimental-claude-tag-2026-10-21`. Without it the API answers `404` to everything, as though the endpoint didn't exist.

**7. Does a `GET` with no body need `content-type`?**

No. `content-type: application/json` goes on requests that have a JSON body. The other three headers go on every request.